Halfway through a long agentic task, an application sends the conversation from Claude Fable 5.2 to another Claude model. The new model receives the messages, yet it may continue without the reasoning Claude Fable 5.2 had worked out. If the destination is Claude Fable 5.1, that reasoning is dropped silently and the request returns no error. The cause is compatibility of thinking blocks, the response blocks that hold reasoning: most models are unable to read the ones Claude Fable 5.2 produces.